**Q: I'm new to plugins in Claude. What kind of thing would I actually type to use Ratehub Mortgage?**

Ordinary questions about Canadian mortgage rates are what the Ratehub Mortgage listing in the Claude marketplace suggests. It offers three examples to try:

- "What are the lowest mortgage rates in Ontario right now?"
- "What is the best 5-year fixed rate from top 6 banks?"
- "Show me the best variable rate options for a $600K mortgage in B.C"

Each example narrows the search differently. The first specifies a province and asks for current rates, the second sets a term, a rate type and a group of banks, and the third combines a rate type, a mortgage amount and a province.